A regional operations director at a logistics firm has been asked by her leadership to propose how software that acts on its own could take over parts of her team's routine work. She has read a great deal but still does not know which project should come first, and she wants something she can watch between meetings.

The webinar "How Anthropic and Asana transform work at scale with AI agents" fits that need. It is hosted on claude.com and offered on demand. Its subject is transforming work with Claude-powered AI agents at scale. The session explains how AI agents address core enterprise use cases, and it gives guidance on where to start, which is the director's open question. The featured speakers are Tony Chang of Asana and Janak Sevak of Anthropic.